Submitting from a private repository is supported for plugins going to Anthropic's directory. You can validate the plugin and submit it in the developer portal at claude.ai/directory/manage while the GitHub repository is still private, and the directory scans it in that state. This lets review begin before you publish your code. The repository still has to be public for publishing the plugin and for relisting it.